A grant writer pastes a very long application, several appendices and the funder's rules into one AI conversation. Halfway through the work, the replies stop respecting the rules. She usually notices only after several drafts have gone wrong, then starts over.

The Working Memory section of the Claude Academy course "AI capabilities and limitations" teaches how to plan for this. The context window is everything a model can pay attention to right now, and it is a hard-edged limit. The course teaches three context-placement strategies: front-loading, chunking and re-supplying critical information. Applied to her task, that means putting the funder's rules up front, working through the application in pieces, and providing the rules again as the conversation grows. The course also teaches sizing up a task against the window before starting instead of discovering the limit mid-conversation.